Having just edited her benchmark harness so that it forwards reasoning settings, a QA lead is ready to start the whole comparison, but she has no proof yet that her edit does anything. The sweep guide in the eval-audit-and-sweep skill, from the "Picking the Right Model" workshop at Code with Claude, puts a small check first. After patching a harness to pass thinking or effort, run two or three tasks with the knob on and again with it off. Then check that output-token counts, or latency, actually differ between the two. The full grid of model and parameter combinations is launched only after that. If the numbers don't differ, the guide says the parameter is probably being dropped somewhere in the call chain.